Small crews often track time on paper, in a shared sheet or in a whiteboard photo. Whatever reasonable layout arrives, Claude maps it to a set of expected columns: who (name or ID), the date, in and out times, break minutes or an already-deducted flag, totaled hours where present, a job, class or cost code where tracked, and a pay type of regular, PTO, holiday or unpaid. This is the spreadsheet upload path, the fallback in the payroll-prep skill of Anthropic's Small Business plugin.